Before lunch, a researcher named Annika ran `/autocompact 1M` in Claude Code so her analysis conversation on Sonnet 5.6 would stay whole. She came back to find it compacted, although it was far below a million tokens. The command did set the auto-compact window, which is how full the context can get before Claude Code compacts the conversation. Idle compaction is a separate mechanism, though: a conversation left idle can still compact below the size she set. To prevent that, Annika needs to turn off idle compaction. The `idleCompaction` setting governs when Claude Code compacts a conversation left idle, so that is the setting to change. Raising the window further is not an option, because Claude Code caps it at the model's context window.